# Worked example: sharing a Claude chat with a friend who has no account

Maya is on the Pro plan and has planned a trip with Claude. She wants her friend Tom to read the itinerary, and she doesn't know whether he uses Claude.

On claude.ai on the web, she opens the chat and clicks "Share" at the upper right. (Had the button been missing, the arrow next to the chat's title offers "Share session" or "Share chat.") Under People with access she enters Tom's address and clicks "Send." One invite goes through; had she hit the daily limit on invitations, the share dialog would have shown a message and she could have tried later.

Tom's invite now reads Pending. That label tells Maya only that he hasn't opened it, since Claude never reveals whether an address has an account. She could remove the invite at any point, and it would expire if left unopened for 30 days.

Tom has no account, so the email sends him to sign up with his address prefilled. He instead picks Google sign-in under a different email and sees "You need access." The page shows which account he is using, so he switches and signs up with the exact address Maya invited. A free account is enough, and he lands on the shared chat.

The next day Maya asks Claude to add a hotel. Tom still sees the snapshot, the copy of the chat made when she shared it. Maya opens the share dialog and clicks "Update shared chat," which swaps in the current version for Tom and anyone else with access.